AWS credentials, rather than a bearer token, authenticate the curl example for creating a Message Batch on Claude Platform on AWS. The access key ID, secret access key, session token and region are read from environment variables:

```bash
curl https://aws-external-anthropic.$AWS_REGION.api.aws/v1/messages/batches \
    -H 'Content-Type: application/json' \
    -H 'anthropic-version: 2026-10-21' \
    --aws-sigv4 "aws:amz:$AWS_REGION:aws-external-anthropic" \
    --user "$AWS_ACCESS_KEY_ID:$AWS_SECRET_ACCESS_KEY" \
    -H "x-amz-security-token: $AWS_SESSION_TOKEN" \
    -H "anthropic-workspace-id: $ANTHROPIC_AWS_WORKSPACE_ID" \
    -d '{"requests": [{"custom_id": "my-custom-id-1", "params": {"max_tokens": 1024, "messages": [{"content": "Hello, world", "role": "user"}], "model": "claude-opus-5-5"}}]}'
```

The signing scheme, switched on by `--aws-sigv4`, is AWS SigV4.